An organization planning to deploy Claude Code with Amazon Bedrock, Google Vertex AI, or Microsoft Foundry can find a separate guide for each of those three platforms. For a general picture of deploying in an enterprise, there is also the enterprise deployment overview. All four appear in the reference list of Claude Academy's "Set up and govern Claude Code" page.